**Paying time off correctly from Gusto data**

A day off that has been approved is paid as PTO or sick time and must not count as worked, while a request still pending only earns a flag. Pay rates are read from Gusto's roster and each person's compensations, whatever a timesheet says. The calls behind these rules are `list_time_off_requests` with `status: approved` for leave, `get_time_off_balances` for balances, and `list_employees` for rates and classifications. They are prescribed by payroll-prep, a skill in Anthropic's small-business plugin.